**I use Claude Code on Bedrock with cross-account access. I remember `awsCredentialExport` being skipped if the machine already had AWS credentials. Is that still how it works?**

That was the earlier behavior, and it changed in Claude Code 2.1.141, released May 13, 2026. Before that version, `awsCredentialExport` was skipped when ambient AWS credentials, meaning ones already resolvable from the environment, were found. From 2.1.141 on, `awsCredentialExport` always ran when it was configured, regardless of those ambient credentials. The change fixed authentication for cross-account access on Bedrock. If your configured export still appears to be bypassed, check with `claude --version` that you have 2.1.141 or later.